# How far to rely on each value in the Compliance API's Get chat messages response

The Compliance API's Get chat messages endpoint (`GET /v1/compliance/apps/chats/{claude_chat_id}/messages`) returns several values that come with limits on their use. They fall into three groups.

The first group is opaque strings, which a client stores and sends back without looking inside. The pagination cursors belong here. `last_id` goes into `after_id` to reach the next page, `first_id` goes into `before_id` to reach the previous one, and `has_more` (default false) signals that more messages exist. The cursor format may change without notice. The `id` of an entry in `generated_files`, the list of files the assistant created through tool use, is opaque too: a value such as `claude_gen_file_abc123` may change its encoding without notice. That entry also has `filename`, `mime_type` when known, `md5` in lowercase hex (null without a stored hash) and `size_bytes` (null when the file has expired or the size is unrecorded).

The second group is a timestamp with partial coverage. The chat's `updated_at` changes on a new message, on a move into or out of a project, and on deletion in claude.ai. A rename or similar edit is not guaranteed to change it.

The third group is an unsigned signal. An uploaded file's `purview_sensitivity_labels` reports the Microsoft Purview sensitivity labels it had when uploaded, as Found, NotApplicable, Unreadable, NotChecked or null. Because the values come from unsigned text inside the file, they justify an alert but do not prove the file's classification. Absence of a label is established only by type `found` with empty `labels`. Since `found` alone does not confirm a label, detection rules must test the entries of `labels`, and an unrecognized `type` counts as unknown.